A genomics analyst kept all his tools in Ubuntu on a Windows laptop and wanted Claude Science working in that Linux environment.

The fit was the Linux command-line version of the Claude Science app under Windows Subsystem for Linux. It needs WSL 2, not WSL 1, with Ubuntu 24.04 or later. With the Linux version already installed, he ran this in the Ubuntu terminal:

```bash
claude-science serve --port 8765 --no-browser
```

He then opened the printed link, which starts with `http://127.0.0.1:8765`, in a Windows browser. Projects created there stay in WSL, while the Windows app keeps its own. The Windows app itself doesn't need WSL.

The standalone app has closed and is no longer offered for download: access ended on December 16, 2026 (January 8, 2027 for Enterprise), and Claude Science is now in Claude.